`AnthropicClient` is the client class of the Anthropic C# SDK, distributed as the NuGet package `Anthropic`. Code brings in the namespaces `Anthropic` and `Anthropic.Models.Messages`, constructs the client with `new AnthropicClient()`, and awaits `client.Messages.Create`. The object passed to that method sets `Model`, `MaxTokens` and `Messages`. Here the model is Claude Opus 5.6 and the single user message is a `UserMessageParam`.

```csharp
using Anthropic;
using Anthropic.Models.Messages;

var client = new AnthropicClient();
var message = await client.Messages.Create(new()
{
    Model = Model.ClaudeOpus5_6,
    MaxTokens = 1024,
    Messages = [new UserMessageParam { Content = "Hello, Claude" }]
});
Console.WriteLine(message);
```